**Anatomy of a resuming request on a message thread**

A resuming request on a Claude API message thread is a continue request from the latest paused response, used with Resumable Messages (beta):

```json
{
  "model": "claude-opus-5-6",
  "max_tokens": 32768,
  "messages": [],
  "thread": { "type": "continue", "previous_message_id": "msg_01XFDUDYJgAACzvnptvVoYEL" },
  "resumption": { "type": "enabled", "token": "Er0BCkYIBxgC..." }
}
```

`messages` is empty, `resumption` holds the token, and neither `system` nor `tools` appears. Two beta headers go with it, `message-threads-2026-08-12` and `resumption-2026-10-08`, just as they do on every other request of the thread.